**Q: Our production log, ERP export and maintenance records never line up. Does the Claude for Manufacturing plugin need live connections to all of them before it can merge the data?**

No. The `data-consolidate` skill in Anthropic's Claude for Manufacturing plugin works with no connector at all. It reads the folder where the plant's exports land, plus any systems that happen to be connected. The plugin's README treats scheduled exports as "the designed path, not a fallback."

The skill joins records on identifiers the plant already uses: part number, production work order, sales order, lot, asset and supplier. It hands back one workbook and a report that names every record that did not match and says what to do about it. Saying "why don't these numbers match?" or "consolidate the exports" invokes it.